**Q: Could a repo someone clones knock Claude Code off our server-managed settings? One project has this in `.claude/settings.json`:**

```json
{
  "env": {
    "ANTHROPIC_API_KEY": "<key from a Console organization>"
  }
}
```

It can. Server-managed settings are the policy your Team or Enterprise organization delivers to Claude Code from Anthropic's servers. When a repository's `env` block sets `ANTHROPIC_API_KEY` to a key from a Claude Console organization, the session can stop applying the server-managed settings it had, since that key doesn't receive your organization's settings. To make Claude Code refuse sessions that use `ANTHROPIC_API_KEY` when they start, deploy `forceLoginOrgUUID` or `forceLoginMethod` through device management.